For a trial to exercise new-user registration, your product can't already hold an account under the tester's Claude email address. The browser also needs to be one that isn't logged in to your product, and the Claude account has to be able to add connectors. Pick a Free, Pro, Max or Ultra account if you can, since a Team or Enterprise one risks a blocked test or an organization-wide addition. Those are the prerequisites for testing **Continue with Claude** sign-up from your connector, which is in beta.